A print shop's developer, Oluwaseun, wants customers to browse several thousand stock designs in chat, see a design before choosing it, and then watch their print job advance. He wonders whether he can avoid writing interface code.

Anthropic's `build-mcp-app` skill normally prefers MCP elicitation, the spec-native option that needs zero UI code, whenever it covers the need. It also names four needs that elicitation doesn't cover and that call for an MCP app widget, an interactive component rendered inline in the conversation. They are picking from a large or searchable list, a visual preview before choosing, a chart, map or diff view, and live-updating progress. For the large list, the stated reason is that elicitation has no scroll or search.

Oluwaseun's catalog browsing, design preview and job tracking match three of the four, so by the skill's routing each one needs a widget.